An uncommitted `.env` file, or another whose name hints at a secret, stops the automatic commit and push in a non-public repository. So does an open pull request on your branch that belongs to another person. In both situations the Claude Code command `/ship` commits and pushes nothing on its own. Unpushed commits aren't guaranteed to stay local, though: when Claude next pushes during a watch, its continuing work on the pull request, they can be included. The secret check covers file names only, not contents.